An admin at a design agency noticed that new hires showed up in Claude Enterprise as soon as they logged in, yet none of them landed in the "Creative" or "Accounts" groups that existed in the company directory. Nothing was broken. The agency used just-in-time (JIT) provisioning alone, which creates a member at first sign-in but does not sync groups from the directory. Under JIT alone, admins create the groups in Claude Enterprise themselves and maintain them by hand. She had two options: keep JIT and own that manual upkeep, or use directory sync (SCIM), which pushes members and their group memberships from the directory ahead of time. The decision about how to pattern groups is the same with either path.